**Q: Pretty sure the advisor in Claude Managed Agents is configured through `skills` or `metadata`. Which one?**

Neither. The advisor is configured in `multiagent`, an optional object at the top level of the agent object (the persisted, versioned configuration that sessions reference by ID). The same object covers three features: subagents, dynamic workflows and the advisor.

The two fields you named do other jobs. `skills` is an array of skill references, and `metadata` stores arbitrary key-value pairs. If the agent uses none of the three multiagent features, leave `multiagent` out.

One interaction matters if you also cap spending with a session budget. A multiagent session shares one budget across all its threads, with no per-thread caps. Creating a budgeted session returns a 400 if the agent or any roster agent, including the advisor's model, uses a model without a list price.